**Q: My crew's timecards are always a bit messy. I figured the payroll-prep skill in Anthropic's small-business plugin would tidy up the odd entries for me in the background. Is that how it works?**

No. The payroll-prep skill always raises anomalies with you and never quietly corrects them. An anomaly here is anything in the hours or pay data that looks wrong: missed punches, overtime spikes, rate changes, hires or terminations in the middle of a pay period, and hours that are off the schedule. The skill flags each one it finds and leaves the decision to you as the owner. After you run payroll, the journal either posts to the ledger or goes to your bookkeeper.